Vulnerabilities and secrets across a codebase can be searched for with a scan that spans static application security testing (SAST), container security, infrastructure-as-code checks and secret detection. Those four areas are what the Claude plugin marketplace listing gives as the security scanning coverage of the Opsera DevSecOps plugin. The scan is started with this slash command:

```
/security-scan
```